Claude Duet is an Anthropic app for busy professionals. In Claude Duet, Claude acts as a proactive agent for work, which Anthropic describes as Claude coming to the user first. Anthropic presents the app on its Claude Resources page under the title "Meet Claude Duet: Your Proactive Agent for Work," along with the line "Work has a new rhythm."